The AthenaHQ plugin for Claude lists deletion tools among those that authorized users can apply to their AthenaHQ workspace. They include:

- `delete_brand_facts`
- `delete_content`
- `delete_location`
- `delete_pillars`
- `delete_prompt`
- `delete_topic`

AthenaHQ, the platform behind these tools, is used for measuring and improving how brands appear across AI answer engines.